Home bakers upload full-resolution phone photos of their loaves to a troubleshooting app. Each Claude API request includes the photo, a long baking reference guide and definitions for a dozen tools, most of which go unused. The developer suspects that he is paying for input that adds little, and wants a number before rewriting anything.

The relevant lever is input-token hygiene, a free win that lowers cost without lowering output quality. Its savings ceiling is the share of input spend going to reference material, tool schemas or oversized media that hygiene changes would remove or defer. He works out what portion of input spend the guide, the tool schemas and the photos represent, counting only what could actually go or wait. With app-side `response.usage` logs, he quotes the ceiling as a percentage of the current bill; from a code read alone, he uses a relative bucket such as "medium".